**Q: Message threads in the Foundry TypeScript SDK: did they ship with 1.0.0?**

No, they arrived one release later. The Anthropic Foundry SDK for TypeScript added API support for message threads in version 1.1.0, released on 2026-10-22, the day after 1.0.0. Version 1.0.0 (2026-10-21) only added support for the new API version `2026-10-21`. To use message threads through this SDK, install 1.1.0 or a newer release such as 1.2.0 (2026-12-09). If you are coming from a 0.x version, that upgrade also takes you past 1.0.0, whose API version change was flagged as breaking.